A freelance translator gave Claude the password for an agency's job portal in spring, so Claude could check for new assignments. About three months later, Claude can no longer sign in with it, even though the portal and his username still appear in his list.

Nothing is broken. In saved logins, the beta feature that lets Claude sign in to websites in its browser (rolling out gradually on Pro, Max, and Ultra plans in the US), a password expires 90 days after it was last saved. The limit is the same whether the login is set to "Ask every time," where he approves each sign-in with a passkey, or "Always allow," where Claude can sign in without asking. An expired password can't be used, and Anthropic deletes it from its database. The site and username don't expire automatically; they stay listed until he removes the login.